`VIDEO_SDK_TOKEN_ENDPOINT` holds the URL from which an Android app fetches its token when it uses the Zoom Video SDK. It appears as a required variable in the Android environment variables reference of the partner-built Zoom plugin's video-sdk skill, in Anthropic's knowledge-work-plugins repository. The place to find the value is the developer's own backend deployment config.